The Environments Work endpoints let you implement your own self-hosted worker for Claude Managed Agents (beta) when you want more control than the `ant` CLI or SDK workers give. You call the endpoints directly. For a reference, read the worker code in an SDK repository:

- Python, `anthropic-sdk-python`: `src/anthropic/lib/environments`
- TypeScript, `anthropic-sdk-typescript`: `src/lib/environments`
- Go, `anthropic-sdk-go`: `lib/environments`